**When the claude-for-legal privacy plugin suggests a reason to withhold data, is it labeled as tentative in any way?**

It is. In the dsar-response skill of the privacy-legal plugin in Anthropic's claude-for-legal repository, every exemption proposed for a Data Subject Access Request carries this explicit note: "proposed — requires attorney review before asserting. Regulators scrutinize blanket exemption claims, so the attorney narrows this list; the skill does not." The wording reflects how the skill divides the work. Claude is told to propose each exemption that has a good-faith basis and flag the uncertain ones, and the decision about which to assert belongs to the reviewing attorney.